# Code review: a status line driven by thinking titles

A pull request adds a status line to a Python chat app that streams from Claude Opus 5.6 on the Claude Messages API. It uses thinking titles, the beta feature (header `thinking-display-titles-2026-12-01`, `thinking.display` set to `"titles"`) that streams short lines about what Claude is working on. The submitted loop, where `stream` comes from `client.beta.messages.stream`:

```python
status = ""
step = 0
for event in stream:
    if event.type == "thinking":
        status = event.thinking
        if status.startswith("Outlining"):
            step += 1
```

**Comment 1: empty events blank the line.** The stream can include deltas such as `{"type":"thinking_delta","thinking":""}`. This loop would overwrite a good title with nothing. Skip empty strings. Each real title is delivered whole in its own `thinking_delta` and ends in `\n`, so replacing the previous title with the newest is correct.

**Comment 2: remove the `startswith` check.** It parses the title. Neither the phrasing, the count nor the language of titles is stable, so the step counter can break.

**Comment 3: start with something visible.** An empty initial `status` shows nothing, and a thinking block might yield no titles. Begin with the app's own indicator.

```python
status = "Working..."
for event in stream:
    if event.type == "thinking" and event.thinking:
        status = event.thinking.rstrip("\n")
```

**Comment 4: history handling.** When the follow-up change adds more turns, return these blocks to the API unmodified. A block with titles behaves like any other `thinking` block and follows the usual rules for sending thinking blocks back.